A record in a vineyard group's change log says that one of Claude's host-and-path rules was deleted, without naming the login it served. The developer wants to show that login beside the row.

This is a Claude Tag rule event in the Activity Feed, and the login is a Bundle credential. The match takes three steps:

1. Find the `ccr_agent_proxy_rule_created` event with the same `rule_id`. This works only if the feed recorded one.
2. Read `injected_credential_id`. If it is unset, the rule is a domain entry.
3. Look for a later `ccr_agent_proxy_credential_rotated` event with that ID in `previous_credential_id`. Its `credential_id` is the credential's new `id`.

A credential deleted with the Claude Tag API (beta, Claude Enterprise organizations only) needs no lookup, because `ccr_agent_proxy_rule_deleted` then holds its `id` in `cascade_trigger_credential_id`.